**Questions and answers on Anthropic's agentic AI webinar for CISOs**

*What situation does "Secure the Advantage: A CISO's Guide to Agentic AI" respond to?*

Anthropic says that chief information security officers (CISOs) are receiving approval requests for agentic AI use cases that did not exist six months earlier. In Anthropic's account, three things are often missing when those requests arrive: a governance playbook, a risk model and a peer benchmark.

*Does the webinar treat approval as a simple accept-or-reject choice?*

It does not. The session offers a mental model for evaluating agentic use cases in which a request is decomposed into "specific actions, scopes, and blast radii you can actually reason about." Anthropic contrasts this with handling the request as a binary "AI yes or no" decision. Blast radius here means how far the effects could spread if something goes wrong.

*Which Anthropic product appears in the session?*

Jason Clinton, Deputy CISO at Anthropic, uses Claude Cowork as one example. The point of the example is that governance primitives, the basic controls placed on an agentic system, can be shipped together with the capabilities themselves.

*Which primitives are named for Claude Cowork?*

Four are named. They are scoped access, network egress controls, SIEM-routed telemetry and admin-paced rollout. SIEM stands for security information and event management.